**Keeping Claude Agent SDK transcripts in Redis (Python)**

For a Python agent whose session transcripts should go to Redis, two packages are needed, the Claude Agent SDK and the Redis client:

```bash
pip install claude-agent-sdk redis
```

The `redis` package is `redis-py`, and its asyncio client, `redis.asyncio`, is what the SDK's example adapter talks through. That adapter is the class `RedisSessionStore` in `redis_session_store.py`, a reference implementation of the `SessionStore` protocol. The `pip` command does not deliver the adapter itself, which sits in the repository's `examples/` directory as unmaintained-for-production reference code to be copied.